Reading from one client matter while working in another is ruled out by the matter-workspace skill of Anthropic's ip-legal plugin (claude-for-legal repository), with one stated exception. According to the skill's notes, it "never reads across matters" except when a particular setting in the practice-level CLAUDE.md has the value `on`. That setting is named `Cross-matter context`.